**Is search gone from Claude's redesigned sidebar?**

I scanned the top of the sidebar and there's no search box. I assume they dropped it?

**Answer:** It wasn't dropped; you're looking at the wrong end. In Claude's new look, the beta layout for the web and Claude Desktop that is rolling out on Free, Pro, Max, and Ultra plans, Search sits at the bottom of the sidebar. A keyboard shortcut opens it as well. Press Cmd+K, or Ctrl+K if you are on Windows or Linux.